In-app Google sign-in supports Code sessions over SSH with Claude Models on Google Cloud (Anthropic managed) in Claude Desktop 20.12914.0 or later. If **Google OAuth scopes** is empty or no wider than the default, and no launcher on the host starts the session, Claude Desktop passes the user's access token to the remote host and renews it. The token lasts an hour. It grants access only to Claude on Google Cloud and to the user's name and email address. The SSH user or a root user on the host can obtain it.